**Questions and answers: what do Agent Skills cost in context tokens?**

Agent Skills are folders of instructions, scripts and reference files that extend Claude. Their token cost depends on which of three loading levels a piece of content belongs to.

*I want to equip twenty Skills. What do I pay before the user types anything?*
Only Level 1, the metadata, is charged up front. The `name` and `description` in each Skill's YAML frontmatter load at startup, every time, at roughly 100 tokens per Skill. Twenty Skills therefore take about 2,000 tokens.

*When does the body of `SKILL.md` start to count?*
It counts once the Skill is triggered. That body is Level 2, the instructions, and its cost is under 5k tokens. A Skill that is never triggered never spends them.

*Do bundled files add to the bill?*
Level 3+ resources are free until Claude accesses them, and what happens then depends on the file. A reference file enters context when Claude reads it. A script is run through bash, and only what it outputs enters context.

*How much material can one Skill carry?*
There is no practical ceiling on bundled content, because an untouched file consumes no context. Comprehensive API documentation, large datasets and extensive example collections can all ship in a Skill, and the unused portion brings no context penalty.

*Is there a name for this scheme?*
It is called progressive disclosure: metadata is always present, instructions arrive on trigger, and resources arrive as needed. The effect is that Claude's context window holds only relevant content at any given moment.